To judge the quality and data hygiene of an email list, divide bounces by emails sent and look for a result below 2%. To judge list health and sender reputation, divide delivered emails by emails sent and look for 95-99%. These two measures are bounce rate and delivery rate, with formulas and benchmarks as set out in the performance-report skill of the marketing plugin in Anthropic's knowledge-work-plugins repository.